Sentry's Model Context Protocol (MCP) server, at `https://mcp.sentry.dev/mcp`, connects to Claude Code over HTTP and uses OAuth for sign-in. Add it from your shell, skipping this step if `sentry` already exists at the same scope:

```bash
claude mcp add --transport http sentry https://mcp.sentry.dev/mcp
```

Next, open your server list at the Claude Code prompt:

```text
/mcp
```

Finish by following the login steps in your browser.